**Q: Java dev. `GoogleCloudBackend.fromEnv()` picks everything up from the environment, but my test needs another workspace. Must I change env vars to do that?**

No, use the builder. With the beta Java client for Claude Models on Google Cloud (Anthropic managed), start from `GoogleCloudBackend.builder().fromEnv()` and chain the overrides onto it:

```java
GoogleCloudBackend.builder().fromEnv()
    .project("my-project")
    .workspaceId("wrkspc_...")
```

Values given this way win over `ANTHROPIC_GOOGLE_CLOUD_PROJECT` and `ANTHROPIC_GOOGLE_CLOUD_WORKSPACE_ID`. `GoogleCloudBackend` comes from `com.anthropic.googlecloud.backends`.

Rust follows the same pattern with different spelling: call `.project()` and `.workspace_id()` on `google_cloud::ClientBuilder::from_env()`. The Java method is camelCase `.workspaceId()`, while the Rust method is snake_case `.workspace_id()`.